Five cents per hour for each container ($0.05 USD) is what an organization pays after it uses up its monthly allowance of 1,550 free hours. Short runs are subject to a 5-minute minimum, and the time is metered apart from tokens. These terms describe the code execution tool on the Claude API when it runs without the qualifying web tools, meaning that the request has no `web_search_20260209` or later and no `web_fetch_20260209` or later.